**Adding slide generation to an existing Messages API integration**

A service already calls Claude with `client.messages.create(...)` and now needs to produce presentations. It can stay on the Messages API, with no agent, session or environment to set up. Those objects (`client.beta.agents`, `sessions`, `environments`) are Managed Agents concepts. What the service adds is an Agent Skill, here Anthropic's pre-built `pptx` package of instructions and files, named in the `container` parameter and paired with the `code_execution_20260521` tool in `tools`.